Mei pays for her own Max plan and drives her laptop's coding sessions from her phone. A friend on a company plan gets a device check before doing the same, and Mei assumes she would need an administrator to get it.

She can turn it on herself. The check is Trusted Devices, which requires a verified device to view or steer Claude Code Remote Control sessions. It is available on Pro, Max, Ultra, Team, and Enterprise plans and is off by default, which is why she hasn't seen it.

On Pro, Max, and Ultra plans, she opens her settings, goes to the Cowork or Account page, and turns on **Require trusted devices**. The requirement then applies to her alone. On Team and Enterprise plans, an Owner turns it on for the organization, and it applies to each member.